A PHP storefront generates product descriptions by taking the first item of Claude's response content and printing it. After an upgrade to a Claude 5 model, that code sometimes finds no description in the first position, and a few descriptions stop short.

On Claude 5 and later models and on Claude Mythos Preview, thinking is on even when the request omits the `thinking` parameter. A response can therefore open with `thinking` blocks, which moves the description further down the list of content blocks.

Two changes fix the storefront. First, the code should pick content blocks by their `type` field and stop relying on position. Second, the output limit needs room for thinking, because thinking and response text share it. The parameter is `max_tokens` in the Claude API, `maxTokens` in the PHP and Java SDKs, and `MaxTokens` in the C# and Go SDKs.